Worktree cleanup in the Code tab of Claude Desktop was changed in v2.16120.0 (2026-09-29), which set two rules. A session's worktree is kept until that session is archived, however long the session sits idle. Worktrees that the user or the Claude Code CLI creates under `.claude/worktrees` are never removed by the app.